Anthropic's `k12-lesson-differentiation` skill chooses between two rendering files when it makes its documents. Claude checks whether its artifact tool can create an artifact from a published type and, if it can, looks at the type list. When **Design** is in that list, Claude reads `rendering/claude-artifact.md`. When Design isn't listed, or there is no such tool, Claude reads `rendering/docx.md`. The first case that applies is the one taken.